AI Fluency for Scientists (beta) on Claude Academy has learners review Claude's changes before a file is updated. Lesson 15 uses two messages in the same chat. The first asks for a preview:

```
Let's actually change these experiments based on the most useful insights from this conversation. Recommend specific changes to the experiments based on that approach. Show me a table: the old experiment, the new experiment, and why you would change it.
```

After deciding that they agree, learners send:

```
I agree with your changes. Go ahead and update the file.
```